**Comparison: two descriptions of Pyvar Regulatory's coverage**

The Claude marketplace page for the Pyvar Regulatory plugin (claude.com/marketplace/plugins/pyvar-regulatory) states what the plugin covers in two places. One is the headline for the plugin as a whole. The other is the entry for pyvar-regulatory, the skill that comes included with the plugin. Both refer to 30 functions and both name seven regulatory areas, but the skill entry is more specific about five of them.

| Plugin headline | Skill entry |
|---|---|
| Basel III/IV | Basel III/IV ratios and output floor |
| FRTB | FRTB |
| ICAAP/SREP | ICAAP/SREP Pillar 2 |
| MiFID II | MiFID II |
| EMIR | EMIR/SFTR |
| Solvency II | AIFMD/UCITS/Solvency II |
| CRR2 | CRR2 buffers |

FRTB and MiFID II read the same in both places. For Basel III/IV, ICAAP/SREP and CRR2, the skill entry narrows the label to particular topics: ratios and the output floor, Pillar 2, and buffers. Three names appear only in the skill entry. SFTR is paired with EMIR, while AIFMD and UCITS are grouped with Solvency II, so a reader who checks only the headline would miss them.

The skill entry also says what kind of functions these are and where they execute. It calls them pyvar's "regulatory-capital functions", and it says that the pyvar-regulatory skill runs all 30 on the live pyvar.com API.